The cloudflared logs and the proxy logs divide the work of diagnosing an MCP tunnel on Claude Platform (research preview). cloudflared's output is checked first when the connection to the tunnel edge fails. The proxy's output carries the other two layers: `tls handshake failed` means Anthropic rejected the proxy's certificate during inner TLS, and `IP validation failed` means an upstream MCP server's address is outside the allowed ranges.